# Worked example: dictating a prompt in Spanish in Claude for Android

Marta uses Claude for Android and usually dictates in English. Dictation is the mobile feature, also present in Claude for iOS, that turns speech into a written prompt. Today she wants to ask for help with a birthday message to her aunt, and she would like to say the request in Spanish.

**Switching the language.** Marta taps her initials in the upper right corner, selects "Speech Input Language," and chooses Spanish from the dropdown. Spanish is one of 12 dictation languages, alongside English, French, German, Hindi, Italian, Japanese, Korean, Portuguese, Russian, Turkish and Ukrainian. As with every language except English, its support is in beta.

**A false start.** She opens a new chat and taps the microphone icon, which sits on the right side of the chat input field. Halfway through, she realizes she has given the wrong name. Tapping the "X" icon cancels the prompt, so it is not sent.

**The second attempt.** Marta taps the microphone again, speaks the full request, and this time taps the arrow icon, which sends the prompt to Claude.

**What remains afterward.** Her request is stored as text in her chat history. The audio recording is not kept under the default behavior, because Anthropic deletes it once the speech has been converted to text.